**Planning note: scheduling a research-heavy week around Claude's limits**

*Goal.* Finish a market study in Claude's Research mode on a paid plan (Pro, Max, or Ultra) while keeping usage credit spending low. Usage credits are the pay-as-you-go balance that applies after included limits are exceeded.

*Constraint 1: resets follow fixed schedules.* Most paid plans combine a session limit, reset every five hours, with a weekly limit, reset once a week. Max and Ultra add a separate weekly limit for Fable on the same once-a-week cycle, and verified Ultra accounts are exempt from the five-hour limit. Turning to usage credits neither speeds up nor delays any reset.

*Constraint 2: Research can be token-heavy.* Multiple searches and comprehensive analysis mean a Research session may use tokens more quickly. Anything beyond the included limits is billed to usage credits.

*Decisions.*

- Where the plan has a session limit, arrange the intensive Research runs around the five-hour windows so included usage is consumed first. A verified Ultra account has no such window to plan around.
- Give every new topic its own conversation to minimize the context window.
- Put the brief and other frequently referenced documents in project knowledge, which avoids repeated uploads.
- Set a conservative spending cap at the start, and revise it according to need.

*Exit option.* When the study is done, usage credits can be switched off in Settings > Usage, at any time. From then on, only the plan's included usage is available.